**To connect a Cowork tool's approval with its outcome, do I have to line events up by timestamp?**

No, there is an exact key for it. In Cowork's OpenTelemetry export, available on Team and Enterprise plans, the `tool_decision` event (logged when a tool permission decision is made) carries `tool_use_id`, a unique identifier for that tool call. A `tool_result` event for the same call, logged when the tool completes execution, has the same `tool_use_id` value.

Join the two event types on that attribute. You then have `decision` and `source` from the `tool_decision` event next to `success` and `duration_ms` from the `tool_result` event for a single call.